Because Zoom webhook subscriptions are account-level, a receiver gets events for meetings it never asked about and must discard them in its own code. The partner-built Zoom plugin for Claude shows this in its Express example: an event from an untracked meeting is skipped, and the response is still a 200 status, sent with `res.status(200).send()`. The decision rests on the meeting ID, taken from `payload.object.id` and converted to a string. That ID is tested with `trackedMeetings.has(meetingId)`, a step the example marks with the comment "CRITICAL: Filter events - only process tracked meetings".